An application built on the Claude API that feels slow can be changed in three places. It can switch to a faster model, with Claude Haiku 5.5 offering the fastest response times. It can give the model fewer tokens to read and write. It can also show output as it arrives instead of waiting for the full answer. Model choice, token trimming and streaming are the three main strategies for reducing latency.